**Q: I keep seeing files named r3_q1.md and r3_verify.md in my math-proof siege run folder. Where do those come from, and what runs them?**

They belong to the proof tail, the closing phase of `/math-proof:siege`. Its select step launches one `math-proof-judge` sub-agent with the SELECT BRIEF. That judge produces up to MAX_COMMIT query files named DIR/r3_q{k}.md, plus exactly one DIR/r3_verify.md, where DIR is the run directory. The next step, the commit wave, runs every r3_q file together with r3_verify.md as one wave of parallel workers. Answers from round waves get screened by the next plan judge, but the commit wave has no screen step. The SHORT tail skips select and has no r3_q files, so its commit wave holds r3_verify.md alone.